**An empty reply is not a reason to quit**

A community radio station's scheduler has Claude build a week of playlists through a slow catalogue scan. The developer's code treats a reply with no content as a crash and exits, losing the scan.

Anthropic's Python tutorial loop for async tools, the Claude Messages API feature for calls that finish in the background, skips such a reply and carries on:

```python
def add_response(content: list[ContentBlock]) -> None:
    if content:
        messages.append({"role": "assistant", "content": content})
        last_results.clear()
```

With empty content, no `assistant` message is stored. The dictionary `last_results`, which holds the most recently stored tool results by `tool_use_id`, keeps its entries. The loop continues. When the scan finishes, the companion helper `add_results` finds those entries, pops the previous results message, and appends a rebuilt one. The scan's final result takes the place of its running result, and no second results message appears. A model that supports async tools is required.